Omar, a backend developer, missed the window to export his phone-to-desktop Claude chats. He found Claude Desktop's data folder on his Linux machine but can't tell which nested directories hold his notes.

The files from Dispatch, the retired limited beta feature in Claude Cowork, sit inside `local-agent-mode-sessions`. That folder is under `~/.config/Claude` on Linux and `~/Library/Application Support/Claude` on macOS, and Windows users search for it by name. From there Omar opens the folder named with his account ID, then the one named with his organization ID, then `agent`.

Inside `agent`, his memory notes are in `memory`. His chat logs are raw files in folders whose names start with `local_ditto_`. He should copy these files out rather than move or delete them. The list of scheduled tasks usually isn't in this folder.